The `review-pr` command of the PR Review Toolkit plugin (pr-review-toolkit) opens with frontmatter, the block of settings at the top of its Markdown file. It sets a description, an argument hint and a list of five allowed tools:

```
---
description: "Comprehensive PR review using specialized agents"
argument-hint: "[review-aspects]"
allowed-tools: ["Bash", "Glob", "Grep", "Read", "Task"]
---
```

Review aspects are optional. Whatever the user types after the command name reaches the command body through `$ARGUMENTS`.